**Two habits that keep automated grading honest**

Show the eval's user some outputs alongside the grades they received, and do it while the rubric can still change. Wherever plain code can verify an output, grade with that code instead of a language model. These habits matter in an eval of a Claude app because an LLM acting as grader, handy and mostly sensible as it is, may reward superficial traits or be gamed. Building the eval without either protection amounts to over-trusting the model judge.